**Questions and answers: what Claude Enterprise smart reports cover**

*What was announced?*
Anthropic's Claude changelog stated that smart reports are generally available for Claude Enterprise. The entry is titled "Smart reports show what a team gets done with Claude and what it costs," and it is filed under IT and admins.

*Where does the information in a report come from?*
It comes from the team's transcripts. Claude reads a sample of them to build the report.

*How is the result organized?*
Claude groups the team's work into workstreams, the units that structure a report. Readers see how much was spent on each workstream, which deliverables were produced, and which points of friction came up most often.

*Can every Enterprise organization use the feature?*
Not at present. Three setups currently exclude smart reports: customer-managed encryption keys, a HIPAA configuration, and a hybrid deployment.

*Does zero data retention for Claude Code block reports in the same way?*
No, its effect is narrower. When an organization has zero data retention for Claude Code, reports can still take in chat and Cowork. Only Claude Code can't be covered.

*What is the practical difference between those two limits?*
The first concerns whether smart reports are available at all, and the second concerns which products a report can include. An organization with a hybrid deployment currently gets no smart reports, whereas one with zero data retention for Claude Code can run them on its other two named products, chat and Cowork.